Developers who want AI assistance on SAP Cloud Application Programming Model (CAP) projects have an entry for that purpose in the Claude marketplace on claude.com. That entry makes it possible to search CDS models and to search the CAP documentation while working on such a project. Its name in the marketplace is SAP CAP MCP Server.